**Getting alerts handled in a Slack channel**

An alert from a bot lands in a channel and someone wants it dealt with. Replying to it with `@Claude triage this`, or mentioning Claude in the channel, gets Claude Tag to act on it. A question about the alert can be answered from the alert itself, since Claude takes in bot messages as context. For scheduled checks in which Claude looks over the channel and reports what needs attention, set up a routine.